**Decision guide: extending or embedding ONLYOFFICE with the ONLYOFFICE Developer Tools skills**

Several skills in the ONLYOFFICE Developer Tools plugin for Claude involve either plugins or embedding. Two questions separate them.

**1. Will the code be a plugin for an ONLYOFFICE product?**

If so, identify the product.

- A plugin for ONLYOFFICE Apps (formerly DocSpace) that is made with the Plugins SDK calls for `apps-plugin-sdk`. Creating, scaffolding, extending or changing such a plugin are the cases it is meant for, and it can audit and explain a plugin as well as build one.
- A plugin that runs inside the ONLYOFFICE Docs editors calls for `doceditor-plugins`, whose guidance is marked v10.0.0. These add-ons are written in HTML/JS, use a `config.json`, an `index.html` and `window.Asc.plugin`, and can add a toolbar button or a side panel, among other elements.

**2. Will an ONLYOFFICE product be embedded instead?**

Again the product determines the skill.

- To place an ONLYOFFICE Apps file manager, document editor or viewer in a web app, use `apps-embed-sdk`. It works with the Embed SDK, `@onlyoffice/docspace-sdk-js`.
- To embed the ONLYOFFICE Document Editor via `DocsAPI.DocEditor`, use `doceditor`. It explains the editor's own API contract (v8.2.0+), including how to assemble the config/document/editorConfig/events payload and implement the `callbackUrl`.

A request to "embed a document editor" can match either skill under question 2, so it helps to state whether the Embed SDK or `DocsAPI.DocEditor` is intended.